**Build plan: a morning test-triage agent on our lab machines**

Goal: each weekday morning, a Claude Managed Agents agent goes through the failed firmware tests from overnight. The logs and test tools sit on lab machines, so the agent's tool calls will run there in a self-hosted sandbox, while Claude runs on Anthropic's side.

**1. Trigger.** We use a scheduled deployment. It runs the agent on a cron schedule, so the agent starts each morning's session itself and nobody has to launch it.

**2. Worker.** Our lab tooling is written in Go, and the Go SDK includes a prebuilt self-hosted worker. It claims sessions from our self-hosted environment and runs their tool calls. The Python and TypeScript SDKs and the `ant` CLI offer prebuilt workers as well.

**3. Memory.** The agent should remember which tests are known to be flaky. It keeps those notes in a memory store, a collection of text documents that it reads and writes and that persists across sessions. In a self-hosted sandbox, the worker downloads the store into the sandbox and syncs it back.

**4. Upkeep.** After some weeks the notes will need ordering. A Dreams job reads the memory store and past session transcripts, then writes a new store with the content reorganized.

**5. Reporting.** A webhook notifies our HTTPS endpoint when events happen in our Managed Agents resources, such as a session's status changing, and our endpoint posts to the team channel. Event deltas, the live previews of response text on the session event stream during generation, are not needed, since nobody watches the run as it happens.